Agent configurations in Claude Managed Agents are a beta feature, and that status holds for every model. An agent configuration is a reusable, versioned definition that bundles a model, a system prompt, tools, MCP servers and skills, and a developer references it by ID when starting a session. Choosing a different model for the agent, such as `claude-opus-5-6` or `claude-sonnet-5-6`, does not change the status: the configuration is in beta in each case.